**Q: Our case files run to hundreds of pages. Does Binti have anything for finding information in them, and how would I check its answers?**

Binti, the child welfare technology company, offers a Claude-powered feature called Chat with Binti AI for that purpose. As Anthropic's case study on Binti describes it, social workers can instantly query case information using natural language instead of searching through hundreds of pages of documents. Chat with Binti AI cites its sources for every answer, so a worker can see where the information came from. It also includes feedback mechanisms for continuous improvement. It is one of three core Binti features that Claude powers.